The business-pulse skill in Anthropic's Small Business plugin pulls four kinds of data from Shopify and routes each to a fixed part of the pulse, its report for the owner. Orders and revenue, covering today and the trailing 7 days, go to Revenue & Sales. The other three pulls all go to the Watch List: fulfillment status, refunds and returns, and low-stock alerts on products that are moving.